The stakeholder-update skill in Anthropic's product-management plugin lays out five steps for communicating a risk, each with a model sentence:

1. State the risk clearly: "There is a risk that [thing] happens because [reason]"
2. Quantify the impact: "If this happens, the consequence is [impact]"
3. State the likelihood: "This is [likely/possible/unlikely] because [evidence]"
4. Present the mitigation: "We are managing this by [actions]"
5. Make the ask: "We need [specific help] to further reduce this risk"